Every step in a grant-tracking assistant happens on websites: Claude opens a foundation's page, reads the deadlines and moves on to the next listing. The nonprofit's developer began by provisioning a whole virtual desktop so that Claude could click around by screenshot.

For work like this, the browser use tool is the closer fit. It lets Claude navigate, read and interact with webpages in the developer's own browser environment, and it is meant for tasks that stay inside the browser.

The computer use tool, which the developer was about to adopt, gives Claude screenshot, mouse and keyboard control of a desktop environment through the `computer_toolset_20260801` toolset. It suits jobs that involve desktop applications. The deciding question is where the task goes: the grant assistant never leaves webpages, so the browser use tool matches it better, while a version that also operated a desktop program would point toward computer use.